**What does the modernize-brief command in the code-modernization plugin actually produce, and what do I pass it?**

It writes one file, `analysis/$system/MODERNIZATION_BRIEF.md`, where `$system` is the system name you give as the first argument. The command belongs to the code-modernization plugin in anthropics/claude-plugins-official, and its arguments are `<system> [target-stack]`. It synthesizes everything already in `analysis/$system/` into the Modernization Brief, the phased plan that a steering committee approves and the plugin's build commands execute against.

The target stack is optional. When you leave it blank, the command takes the target recorded in `analysis/$system/INTENT.md`. If no target is found there either, it has Claude recommend one from the assessment.